Section 10.1.5, "Key Roles and Study Governance", of the FDA/NIH clinical protocol template in Anthropic's clinical-trial-protocol skill asks for the name and contact information of two people: the Principal Investigator and the Medical Monitor. Each gets the same set of fields, namely name, degree and title, institution name, address, phone number, and email.